**Re-invited a teammate. Do his old Claude API keys come back?**

*We removed a developer from our Claude Platform organization by mistake and invited him again the same afternoon. His scripts still have his personal key. Surely it reactivates once he rejoins?*

It doesn't. Personal API keys are archived when their user is removed from the organization, and a re-invitation does not restore archived keys.

After rejoining, he has to create new keys and swap them into his scripts in place of the archived one. Note that the trigger for archiving is removal from the organization. Removal from a single workspace is a separate case, in which a personal key stops working in that workspace shortly afterwards.